**Local vs. remote session pulls: same throttling?** *Claude Compliance API. I pace everything under 600 requests a minute and figured that covers it.*

That pacing covers local sessions, but it isn't the whole story for remote ones. The local session endpoints, which return transcripts of sessions on users' machines, count only against the limit of 600 requests per minute that all `/v1/compliance/*` endpoints share. That limit applies per parent organization.

The remote session endpoints return transcripts of Cowork sessions started on claude.ai web or mobile, Claude Tag sessions started in Slack, and sessions in the new projects experience. Calls to them count against the shared limit and also against a second request budget. Your remote transcript job has two budgets to respect, while the local job has one.